**Explicit handles in stateful MCP tools**

An explicit handle is a value that a Model Context Protocol (MCP) server returns from a creation tool and then accepts as an argument on subsequent tool calls. It lets the server keep state across calls, such as a shopping cart, an open browser context, or a database transaction. Handles are needed because MCP, in specification version 2026-07-28, has no protocol-level session, so implicit per-connection state cannot be relied on to relate one tool call to the next. The recommendation to use handles is non-normative guidance for tool design.